# Worked example: one Write approval relayed through a Claude Code channel

A developer has left Claude Code running and stepped away with a phone. Their two-way channel, a TypeScript MCP server that checks senders against an allowlist, has opted in to permission relay. Channels are in research preview.

**Claude calls `Write`.** The terminal dialog opens. In parallel, Claude Code generates an ID and sends the server `notifications/claude/channel/permission_request`, a Claude Code extension carried over standard MCP transport. Its `params` hold four strings: `request_id` (here `hwkcd`), `tool_name` (`Write`), `description`, and `input_preview`.

**The server builds the chat message.** For Write, `input_preview` carries the file path and the content as JSON-shaped text keyed per top-level field; for Bash it would carry the command. The server shows it because there is space, though it could omit it from a one-line message. The content here is 6,000 code points and the client is v2.1.211 or later, so that field exceeds the 3,500 limit and arrives as its start and end around a `⋯ N code points elided ⋯` marker. The short path is measured separately and comes through whole, with the JSON's structural quotes intact.

**The developer replies `yes hwkcd`.** The inbound handler turns the message `text` into a verdict rather than forwarding it to Claude:

```ts
const m = /^(yes|no) ([a-km-z]{5})$/.exec(text)
if (m) {
  await mcp.notification({
    method: 'notifications/claude/channel/permission',
    params: { request_id: m[2], behavior: m[1] === 'yes' ? 'allow' : 'deny' },
  })
  return
}
```

**Claude Code resolves the prompt.** The ID matches an open request, which is the condition for applying a verdict. Both prompts were live and the phone answered first, so `'allow'` lets the write proceed and the terminal dialog closes. A `'deny'` would have rejected the call. Neither verdict carries over to future calls.